Qualified Health's Claude-powered platform, which identifies patients who qualify for evidence-based interventions, leaves clinical decisions to people, according to co-founder Justin Norden, MD. "There are no fully automated clinical decisions being made," he said. Norden stated that clinicians review every output, with direct validation against source data, meaning the underlying clinical records, and that human oversight is built into the system by design.